**What's actually in the "planning" block that Claude prints in the Claude Cookbook's synthetic test data notebook?**

It has two parts. In the Python notebook "Generate synthetic test data for your prompt template", the plan written by `claude-sonnet-5-5` first summarizes what the prompt template is for. It then covers each variable, describing who would supply it in production and what a realistic value looks like in length, format and tone.

For the Acme Corporation support bot example, the plan said that `DOCUMENTS` would come from the company or a developer and should run several hundred words, with headings or Q&A format and a neutral, professional tone. It said that `QUESTION` would be typed by a human customer and should be casual and one to a few sentences long.